Pairs of lines beginning with `event:` and `data:` are what a streamed Claude API response looks like on the wire. The first line of a pair gives the event's name; the second is a JSON object that states the same name again under `type`, so a parser can identify the event from either line.

```
event: content_block_delta
data: {"type":"content_block_delta","index":0,"delta":{"type":"text_delta","text":"Hello"}}
```

This format is Server-Sent Events, and it is what developers handle when they use raw HTTP in place of an SDK.